**Keeping real tokens out of sandboxes on your own deployment**

A team running its own Claude Managed Agents server can give agents access to an API without placing the token in the sandbox. A line in the hosted guides about self-hosted sandboxes lacking support may suggest otherwise, but it refers to the hosted service. The team first turns on the egress gateway, since the server accepts such secrets only with the gateway on. It then follows the hosted guide's steps for adding a credential. The feature in use is the environment variable credential.